**Two entries in `tools` put a database within a script's reach**

For a script written by `claude-opus-5-6` to run SQL through your own tool, the Claude API request needs a sandbox to run in and a tool marked as callable from it. This `tools` list for the Python SDK supplies both:

```python
tools=[
    {"type": "code_execution_20260120", "name": "code_execution"},
    {
        "name": "query_database",
        "description": "Execute a SQL query against the database",
        "input_schema": {
            "type": "object",
            "properties": {
                "sql": {"type": "string", "description": "SQL query to execute"}
            },
            "required": ["sql"],
        },
        "allowed_callers": ["code_execution_20260120"],
    },
],
```

The first entry provides code execution, which must be `code_execution_20260120` or later. The marking on the second is `allowed_callers`, the field naming which contexts can call that tool.